The Claude Academy course "AI Fluency for creative work" is made up of 8 lessons and has a listed length of 5 hours. It contains 1 quiz, which comes at the conclusion. Learners who complete that quiz receive the course's completion badge.